**Preview doesn't find the dev server in my monorepo's subfolder**

I opened the top-level folder in the Claude Desktop Code tab. The web app, with its own dev server, is one level down, and the preview never picks it up. I thought detection was automatic?

**Answer:** It is automatic, but it is tied to the folder you selected when the session started. Claude detects your dev server setup and stores the preview configuration in `.claude/launch.json` at the root of that folder. Preview also uses that folder as its working directory, so when you select a parent folder, subfolders with their own dev servers aren't detected automatically.

You have two fixes: start a session directly in the subfolder, or add a configuration for that server to `.claude/launch.json` manually.